Managing one's own ad accounts, running several clients' accounts, comparing two brands, shifting budget, reviewing campaigns and launching ChatGPT ads each have a matching item in one Claude marketplace listing. In that order the items are ads-manager, agency-multi-account, brand-vs-brand, budget-reallocation, campaign-review and chatgpt-ads. All six appear as included in the AdWhispr Ads & Marketing Agent plugin.